**I have the `developer` role, so why is my colleague's PDF missing?**

*New here! A teammate uploaded a document to our self-hosted Claude Managed Agents server through the Files API, and I assumed developers could see everything. I can't find it.*

The `developer` role doesn't grant a view of the whole file store. On a self-hosted server, where the Files API is in preview, people with the `developer` or `user` role reach two groups of files: the ones that they uploaded themselves, and the files of sessions that they're allowed to read. Your teammate's upload isn't yours, so it's out of reach unless it's among the files of a session that you can read. Administrators and the server API key are the identities that reach every file.